An MBA student building a practice buyout for a case competition gets a return figure that makes no sense, and he can't tell whether the deal is bad or the spreadsheet is.

The lbo-model skill in the model-builder plugin of Anthropic's financial-services repository lists wrong signs or incomplete ranges as the cause of IRR/return errors in an LBO (Leveraged Buyout) model. IRR is the internal rate of return; MOIC is total proceeds divided by total investment.

For returns analysis, the skill's checklist has Claude verify that exit or terminal values are calculated correctly, that cash flows are negative for the investment and positive for proceeds, and that the IRR and MOIC formulas reference complete ranges. The student's fix follows the same path: confirm the purchase outlay is entered as a negative, confirm exit proceeds are positive, and make sure the formula covers every period.